**Decision guide: tracking long-running MCP work under the SEP-1686 design**

These choices reflect SEP-1686, the Model Context Protocol (MCP) proposal created 2025-10-20 that introduced tasks, meaning requests given a task ID so that status and results can be fetched later. The proposal is a historical record of the experimental feature in the `2025-11-25` specification, so confirm any decision against the current specification.

**The server must work with arbitrary clients.** Tasks fit this need. The proposal offered them as a standardized, protocol-level mechanism whose semantics are the same everywhere, so a host application needs no knowledge of server-specific conventions.

**The server already reports progress through a status resource.** It could keep doing so. Resource-based tracking remained possible for servers that prefer it or already use it, although it stays a convention of that server.

**Only a few request types are slow.** Partial support was allowed. A server could begin with high-value request types, support tasks on some requests but not others, and expand incrementally. Clients use tasks opportunistically where they exist, and neither side has to coordinate its updates with the other.

**The operation runs for hours or longer.** The proposal focused on client-driven polling and acknowledged that continuous polling becomes impractical at that scale. Server-initiated push notifications were future work only. As envisioned, they would announce completion or failure, a milestone or significant state transition, or a need for input alongside the `input_required` status. Webhook-style mechanisms and persistent notification channels were the suggested means, with the choice depending on transport capabilities.